While reviewing a colleague's code, a backend engineer named Lucía notices that their public address accepts any message claiming a Zoom meeting has started. She wants proof that each message really came from Zoom.

The Zoom plugin's webhook server example (anthropics/knowledge-work-plugins) supplies a `verifySignature` function for this. It reads the `x-zm-signature` and `x-zm-request-timestamp` headers and returns false if either is missing. Otherwise it builds a message from the timestamp and the JSON body, hashes it with HMAC-SHA256 using the webhook secret, encodes it as hex, prepends `v0=`, and compares the result with the signature header.

```javascript
function verifySignature(req) {
  const signature = req.headers['x-zm-signature'];
  const timestamp = req.headers['x-zm-request-timestamp'];

  if (!signature || !timestamp) {
    return false;
  }

  const message = `v0:${timestamp}:${JSON.stringify(req.body)}`;

  const hashForVerify = crypto
    .createHmac('sha256', WEBHOOK_SECRET_TOKEN)
    .update(message)
    .digest('hex');

  const computedSignature = `v0=${hashForVerify}`;

  return signature === computedSignature;
}
```

`WEBHOOK_SECRET_TOKEN` holds the webhook secret from `process.env.ZOOM_WEBHOOK_SECRET`.